**Q: Any valid JWT from my VM's identity provider should do for Claude Platform MCP tunnel setup, shouldn't it? It's signed and unexpired.**

A valid signature isn't enough. The OIDC JWT you place in `ANTHROPIC_IDENTITY_TOKEN` has to line up with your Workload Identity Federation rule, and the audience is the part to watch: the audience you request when minting the token must match the audience on the rule.

Two other pieces must be in place before `docker compose run --rm setup`. Register the token's issuer, and set the rule's subject. The Workload Identity Federation guide for your identity provider covers registering the issuer, setting the subject and minting the token. All of this applies to the programmatic access path of MCP tunnels on Claude Platform, currently in research preview.